Windsor.ai for Social Media, a Claude marketplace connector for organic social, lists TikTok changes that all concern comments. It can reply to comments, hide them or unhide them. Deletion on TikTok applies to the account's own comments and replies. The connector's listing states that Claude asks the user to confirm each change before it runs.